**We have a monorepo, and the web team wants a Claude Code skill that belongs only to their package. Can a skill live in a subfolder instead of the repo root?**

Yes, Claude Code calls this a nested skill. It lives at `<subdir>/.claude/skills/<skill-name>/SKILL.md`, for example:

```text
apps/web/.claude/skills/deploy/SKILL.md
```

Sessions started in `apps/web/` or any directory below it load the skill. A session started higher up, such as at the repository root, doesn't have it at launch but can load it once Claude works on files in that subdirectory. One exception applies: while the Claude Code sandbox is on, and until you restart after switching it off, working on files there doesn't trigger the load. In that case, start Claude Code in the subdirectory or `/cd` to it.